The data behind mgdb, the metagenomic database plugin for Claude, is a fixed snapshot. Genomes released after early February 2026 are not included in it. A search through mgdb therefore won't return proteins from genomes that appeared in public sequence archives after that point, whether the search is by sequence or by structure.